`display_name` is a read-only string under `items.group.model_group` in the `anthropic_rate_limits` data source of the Anthropic Terraform provider (public beta). It gives a human-readable name for the model group, for example `Claude Sonnet 4.x`. The name is for display only and may change. Among the six rate-limit group types, `model_group` is the only one that has this attribute besides its `id`.

```hcl
data "anthropic_rate_limits" "families" {
  group_type = "model_group"
}

output "family_name" {
  value = data.anthropic_rate_limits.families.items[0].group.model_group.display_name
}
```